A helpdesk technician at an insurer receives a ticket saying only that an analyst's Claude for Office add-in won't connect. She asks the analyst to press **Copy error details** on the connect-failed screen and send the text. The `debug` command of Anthropic's claude-for-msft-365-install plugin tells Claude always to start from this error paste when the admin has one, because it carries everything. Its structure is:

```
Claude for Office connection failed (<Provider>)
Build: <sha>

<friendly message>

Request:
  <key>: <value actually sent>
  ...

Manifest params:
  <key>: <value the deployed manifest carries>
  ...

Raw error:
<SDK/HTTP error>
```

From one paste she gets the provider, the build SHA and a friendly message. She also sees the values actually sent (`Request:`), the values in the deployed manifest (`Manifest params:`), and the underlying SDK or HTTP error (`Raw error:`).